Denial records for Inference hooks, kept in a Claude Enterprise organization's Activity Feed, include identifiers that let you join each denial to its counterpart in your own system. File checks (beta) add records too, for files your AI security server denied and for files that proceeded because no verdict could be obtained. A record of that kind states that a file was involved and contains no other data about the file.